A company building an IT helpdesk agent buys its software through a cloud provider, and the developer wants to know whether the hosted agent can run there and whose prices count. For Claude Managed Agents, the answer depends on the platform. Claude Managed Agents is not available on partner-operated cloud platforms, with one exception: Amazon Bedrock.

On Amazon Bedrock, AWS bills the sessions, and Anthropic's Claude Managed Agents rates don't apply. A developer who chooses Bedrock should not build the estimate on Anthropic's figure of $0.08 USD per session-hour or its other session rates. Claude Platform on AWS is billed differently from Bedrock: there, session token and runtime charges convert to Claude Consumption Units at the standard rate.